A credit analyst's template has short row labels such as Revenue, COGS and Taxes, but the manufacturer's 10-K uses longer captions, and it says "Net sales" where she expected revenue. She needs to know which caption feeds which row.

The income statement mapping in the SEC Filings Data Extraction Reference, part of the 3-statement-model skill in Anthropic's anthropics/financial-services repository, takes its figures from the Consolidated Statements of Operations:

| Filing line item | Model line item |
|---|---|
| Net revenues / Net sales | Revenue |
| Cost of goods sold | COGS |
| Selling, general and administrative | SG&A |
| Depreciation and amortization | D&A |
| Interest expense, net | Interest Expense |
| Income tax expense | Taxes |
| Net income | Net Income |

Both "Net revenues" and "Net sales" go to the Revenue row, which settles her question.